A construction firm's purchasing clerk spends her afternoons chasing site managers for a yes or no on material orders. She asks whether they could decide with one tap inside Zoom.

The Zoom Team Chat skill (`build-zoom-team-chat-app`), from the partner-built Zoom plugin in anthropics/knowledge-work-plugins, describes an approval workflow pattern: Request → Send card with buttons → User clicks → Update status → Notify. In her case, an order comes in, a bot sends the manager a message card with buttons, the manager clicks one, the order's status is updated, and a notification goes out.

The skill classes button actions under the Chatbot API, which sends messages as a bot. Its webhook handler reacts to an approving click with a confirmation message:

```javascript
case 'interactive_message_actions': {
  const { actionItem, toJid, accountId } = payload;

  if (actionItem.value === 'approve') {
    await sendChatbotMessage(toJid, accountId, {
      body: [{ type: 'message', text: '✅ Approved!' }]
    });
  }
}
```